`truncated` is the `status` given to a `results.jsonl` row in the `/claude-api build-eval` layout when the Claude response hit `max_tokens`. Other rows carry `ok`. The truncated row stays in the results file together with its `stop_reason`. The report counts such rows but leaves them out of the means, so an answer that was clipped is not scored as wrong.